**What `>0q` at startup and `>4m` after exit mean**

If you see `>0q` as Claude Code launches or `>4m` once it quits, you are looking at the tail ends of two Claude Code control sequences. Terminals built on a VTE library older than 0.53 print them to the screen. To remove the text, update to Claude Code v2.1.301 or later, which leaves both sequences out whenever it identifies a terminal of that kind.